**I maintain agent skills, and I read the QuickDesign skill as treating an ordinary typed pause as just as much a confirmation gate as the clickable picker. Is that a fair reading?**

That reading is correct. The QuickDesign skill, in the quickdesign plugin of the anthropics/claude-plugins-community repository, sums up its mental model this way: `AskUserQuestion`, the tool that gives the user a clickable picker, is for "forks in the road", and plain prose pauses are for "open-ended review". A fork is a choice between alternatives, such as model, style or aspect ratio. Open-ended review is a moment where the user looks at something, such as an image edit, and may type custom feedback. In the skill's words, "Both are confirmation gates; they're just different shapes."